Since a volunteer-scheduling platform moved to several servers, roughly half of the charities trying to pay for their own Claude usage get stuck. Each server keeps the approval's random secret in memory, and a server that can't find one generates a new one. Retrying with the correct value fails too.

The logs show `invalid_grant` from the code exchange in Linked billing, a Claude Platform OAuth beta. It has four possible causes: a wrong redirect URI, a wrong PKCE code verifier, an expired code (they last 5 minutes), or a code that was already used.

Here the verifier is wrong, and that explains the failed retries. A wrong verifier or redirect URI uses up the code, so the charity has to approve again. Store the verifier on the back end where every server can read it, tied to the browser session and the customer's record.